**Something spiked our Claude API token consumption yesterday afternoon, and my daily report is too coarse to show when. How fine-grained can usage data from the Admin API get?**

Down to the minute. The Admin Messages Usage API (`usage_report/messages`) aggregates usage into time buckets, which are fixed intervals whose size you set with the `bucket_width` parameter. It supports three values:

| `bucket_width` | Interval | Suited to | Max buckets per request |
|---|---|---|---|
| `1m` | 1 minute | High-resolution analysis | 1440 |
| `1h` | 1 hour | Medium resolution | 168 |
| `1d` | 1 day | Daily analysis | 31 |

At those maximums, one request covers 24 hours at `1m`, 7 days at `1h` or 31 days at `1d`. For your spike, query yesterday with `1h` to find the hour, then switch to `1m`. The Cost API (`cost_report`) offers only `1d`.